On the train to a client site, Anders lost his connection just as Claude Desktop was fetching the Claude Code component. From past experience he assumed that he had to quit the app and open it again, and he had even written that step on his team's troubleshooting page.

The restart step was out of date. Claude Desktop v6.28899.2 (2026-11-19) improved recovery from a failed Claude Code download: the app tries again on its own within minutes instead of waiting for a restart. On that version, Anders can leave the app open after a failed download and give it a few minutes to retry. The earlier behavior, in which the app waited for a restart before trying again, is the one that his team's page described.